**Does the Code tab in Claude Desktop run inside the same virtual machine as Cowork? I assumed everything was isolated there on Claude for Government.**

It does not. The dedicated local virtual machine handles shell commands and model-written code for Cowork and for the file-analysis steps in Chat. Code, the software development mode of Claude Desktop, works differently: its sessions use Claude Code built into the desktop application, and they run on the user's workstation itself. When Claude runs a shell command in a Code session on Claude for Government, the workstation's own operating system executes it under the user's own account. A review of Code sessions should therefore look at the workstation and that account, not at the virtual machine.